**Our gateway authorizes Claude Tag tokens on `tenant` and `agent_id`. Can I copy that logic into an AWS trust policy and a Google Cloud condition?**

Not as written, because each destination reads different claims from the Claude Tag identity token. A gateway or an authorization server can read every claim, so it may use `tenant` (your Claude organization ID) and `agent_id` instead of `sub`, since they repeat the subject's two parts.

An AWS trust policy matches on `sub` and `aud` only, and every organization's AWS tokens share the audience `sts.amazonaws.com`, so the organization check there has to be on `sub`. A Google Cloud attribute condition can read `sub` or `tenant`.